**The gateway stops starting after an upgrade**

On a Monday morning, Kwame updates the Claude apps gateway that his logistics company runs, and it no longer comes up. He has changed nothing in the config. Months ago, though, a colleague pasted an odd-looking file path into one of the MCP server entries.

That path is the first thing to check. Claude Code 2.1.281 (September 23, 2026) changed the Claude apps gateway to refuse to start when the `envHelper` path of a `managedMcpServers` entry begins with `\??\` or `/??/`. The reason is on the client side: current Claude Desktop refuses to run a path in that form. To fix it, Kwame goes through every entry under `managedMcpServers`, finds each `envHelper` value that begins with either prefix, rewrites the path so that it starts with neither, and starts the gateway again.